**Checklist: measuring skill triggering and listing cost in Claude Code**

Two things affect whether Claude can match a request to a skill: the wording of the description, and whether that description survives in the skill listing, the set of names and descriptions Claude Code loads into context under a character budget.

**Measure the wording (skills shipped in a plugin)**

- Write an eval case that uses a `tool_used: Skill` grader.
- Run it after every description change, which shows the trigger rate across realistic prompts and replaces testing them one at a time:

```bash
claude plugin eval
```

**Measure the listing**

- Run `/doctor` for an estimate of the listing's context cost and its biggest contributors.
- Run with `--debug` and look for the warning Claude Code writes to the debug log when the listing exceeds its budget.
- Run `/skill-doctor` to find skills worth turning off. It needs Claude Code v2.1.252 or later and a session that doesn't skip feature-flag fetching. Run it in the terminal on the machine where the session is running, because the report isn't available over Remote Control.

**Raise the budget if the skills are all worth keeping**

- As a fraction of the context window, use the `skillListingBudgetFraction` setting. This value means 2%:

```json
"skillListingBudgetFraction": 0.02
```

- As a fixed number of characters, set the `SLASH_COMMAND_TOOL_CHAR_BUDGET` environment variable.